**Q: Pliant connector for Claude: what does it cover?**

Pliant, a corporate card and spend management platform, lists six key feature areas for its Claude connector:

- **Spending:** explore transactions, account activity and trends.
- **Receipts:** find receipts and get your receipt-inbox address.
- **Transactions:** comment, categorize, assign and split.
- **Accounting:** maintain suppliers, projects, categories and VAT rates.
- **Cards:** request cards, change limits, lock or unlock, and approve requests.
- **Members and teams:** invite and update members, and organize teams and budgets.

Work in any of the six areas stays within your existing Pliant permissions, and the Claude marketplace listing says that changes require your approval.